An IT administrator at a university keeps a table that links staff records to their Zoom Team Chat identities. His import script tidies every text field by trimming it and converting it to lowercase, and he wonders whether the chat identifiers should get the same cleanup.

Those values are JIDs, which identify users and bots in Team Chat. The JID formats quick guide in the team-chat skill of the partner-built Zoom plugin for Claude (anthropics/knowledge-work-plugins repository) gives two tips that apply: "Treat JIDs as opaque identifiers" and "Store them exactly as received." An opaque identifier is handled as one whole value, with no meaning read into its contents. Following that advice, the administrator excludes the JID column from the cleanup step and saves each string character for character as Zoom delivered it.